**Prompting for the result of a reconciliation**

A good reconciliation prompt names the deliverable: a report, journal entries that correct the errors, or the two together. For example: "Can you analyze the transactions, match them to the right accounts, and flag anything that doesn't line up? If there are discrepancies, I'd love journal entries to fix them." This is the approach for Claude Cowork, where Claude pulls the chart of accounts and bank statements from a folder and checks each transaction against the source documents while the user works on something else.